**Question:** I set `response_inclusion` to `"excluded"` on Claude's web search tool, but search results still show up in some responses. Is it broken?

**Answer:** Probably not, since the setting has a limited scope. On `web_search_20260318` in the beta Messages API, `response_inclusion` applies only when a completed code_execution call in the same turn consumed the search result. In that case `"full"`, the default, returns the complete content, and `"excluded"` drops the nested `server_tool_use` and result block pair entirely.

Two kinds of results are always returned in full: those from direct calls, and those from code_execution calls that paused before completing. They stay so they can be sent back on the next turn.

```json
{
  "type": "web_search_20260318",
  "name": "web_search",
  "response_inclusion": "excluded"
}
```